An appliance maker splits its long product manuals into paragraphs so a support bot can look up answers. A paragraph that reads "hold the button for five seconds to reset it" never says which appliance it concerns, so the developer wrote a script that pastes the manual title and chapter name onto every piece.

Contextualized chunk embedding models replace that workaround. They produce one vector per chunk, a piece of a document, and each vector captures full document context without manual metadata augmentation. Anthropic offers no embedding model, and Voyage AI by MongoDB, the provider its guide covers, has two of this kind. `voyage-context-4` is optimized for general-purpose and multilingual retrieval quality, and `voyage-context-3` is its previous generation.

In the `voyageai` Python package, she calls either model with `contextualized_embed()` instead of `embed()`. Both return 1024 dimensions by default and also support 256, 512, and 2048.